**Incident review: a job adopted a plugin it could not prove it created**

*What happened.* A deployment job called Create a plugin in the Claude Plugins API for a plugin named `sales-helper` and received a `502`. It sent the create again and got `409 plugin_name_taken` with a `details.plugin_id`. The job took that ID as proof of its own success and continued. A second job, which shared the API key, had created a plugin with that name the day before.

*What was right.* Resending the create is the correct check. Because a marketplace normally holds only one plugin with a given name, the second response reveals whether the name is now taken.

*What was wrong.* The `409` shows that a plugin with the name exists, and it does not show who made it. The job should have fetched the plugin from `details.plugin_id` and applied two tests:

* **Ownership.** The plugin's `created_by` must be an `api_actor` with the key's `api_key_id`. With a shared key, `release_notes` must also match what this run uploaded. For a plugin, those notes come from the version that `latest_version_id` names.
* **Time.** The plugin's `created_at` must not be earlier than the first attempt, allowing for a difference between the job's clock and the server's.

Here both tests would have failed. The plugin was a day older than the first attempt, and its latest version had `release_notes` of `null`, which means that the plugin is to be treated as not yours.

*Correction.* The job now continues only when both tests pass. In every other case, including a `409 plugin_name_taken` without `details.plugin_id`, it handles the response as an ordinary `plugin_name_taken` error. Each build also writes its own `release_notes`.